**I'm new to Claude Code and got "Your account is on hold". Is that a glitch with my login?**

It isn't a login glitch. The Claude account behind your login has been suspended. Claude Code has two versions of the message:

```text
Your account is on hold and can't use Claude Code. View details or appeal: https://claude.ai/restricted
Your account is on hold and can't sign in to Claude Code. View details or appeal: https://claude.ai/restricted
```

The first appears when Claude Code tries to renew your saved login and learns of the hold. The second appears when a sign-in you complete in the browser reports it. Open https://claude.ai/restricted to view the hold's details or to appeal. Another sign-in with the same account won't clear the message.